**New Claude Tag admin here. Where do I click to let one more Slack channel use a service we already connected?**

Start from the connector itself. In Claude Tag's admin settings at `claude.ai/admin-settings/claude-tag`:

1. Under **Claude's access**, open the **Claude's connectors** tab and open that connector's page.
2. Find **Assign access**. Either pick the credential in the **Access** column of the channel's workspace, or select **Add place** and add the channel.
3. Select **Save changes**.

One exception applies: when the connector is held by a bundle, you add the channel to that bundle's **Where it applies** list instead. Afterward, test in a new Slack thread, or name the service in your request if you stay in an existing one.